**What happens when a hook crashes or hangs**

A hung filter on Claude Code's self-hosted Agent Proxy has its process group killed once the timeout passes, and the request is not handed to Anthropic's check as a backup. The same holds if the request hook (the executable named `request`) dies from a signal, exits with a code such as 1 that isn't 0, 2, or 3, or exits 3 having written nothing to standard output. For each of these failures, the session receives status 503.